The `AnthropicClient` constructor in the C# SDK v13 does not look up an environment credential. On Claude API version `2026-10-21`, a client given no credential looks for one when it is first used. As a result, an `ANTHROPIC_PROFILE` value naming a profile that doesn't exist throws from the first request, where earlier it threw from the constructor. During that lookup, an `ANTHROPIC_API_KEY` or `ANTHROPIC_AUTH_TOKEN` that is empty counts as unset.